A team that wants Claude to build a budget, tracker, or model, and then wants to keep editing it together in shared cells at the same time as Claude, is looking for Claude Sheets. This spreadsheet is built into Claude and is currently a beta product for common spreadsheet work on Pro, Max, Ultra, Team, and Enterprise plans. Capacity runs to over 500,000 filled cells per sheet. Because a sheet is an artifact, you find the ones you created in the Artifacts tab.